The team behind a code review bot merges its agent's contradictory notes by hand every Friday. One engineer has heard that Claude can do this tidying itself and wants to know where the capability lives and how mature it is before dropping the ritual.

The capability is called dreams. A dream reads an agent's memory store alongside past session transcripts and outputs a separate store with duplicates merged and stale entries replaced. Dreams are offered through the Managed Agents API on the Claude API, and their status there is research preview, on select models. The team requests access at https://claude.com/form/claude-managed-agents and picks a supported model, such as Claude Opus 5.6 or Claude Sonnet 5.6. Since a dream never modifies its input store, the engineers can compare the output with their hand-merged notes and discard it if they prefer their own.